A freelance developer who maintains a small invoicing app for a bakery saw that a new major version of Anthropic's Python library was out. She wondered whether she could bump the version number on a Friday afternoon and move on.

Anthropic describes Python SDK 1.0 as a breaking release and advises checking before upgrading. A breaking release is one where code written for earlier versions may stop working without changes. In this version the minimum Python version is 3.10, the HTTP layer moves from httpx to httpx2, several long-deprecated features are gone, and some behavior differs on the async client and in `AnthropicBedrock`.

Her practical step is to read the migration guide for Python SDK 1.0, which has before-and-after snippets for every change. She can compare each snippet with her own code and fix what matches before she installs the new version.